Whether the whole session or just one call waits for approval in Claude Managed Agents depends on the tools in use. Ordinarily, a call carrying `evaluated_permission === 'ask'` sends the session idle until a `user.tool_confirmation` arrives. With async tools the wait is limited to that call, and a client may never see the session go idle over it. The signal present in both situations is the tool-use event marked `'ask'`, so a client should answer that event when it appears on the stream and not rely on `session.status_idle`.